AE documentation in Anthropic's clinical-trial-protocol skill is a fixed list of items recorded for each adverse event (AE). The AE term is written in the participant's words and then translated to medical terminology. Start and stop dates are noted, along with severity as a Common Terminology Criteria for Adverse Events (CTCAE) Grade 1-5 and seriousness as a yes/no on serious adverse event (SAE) criteria. Relationship is Not Related, Unlikely, Possible, Probable or Definite. The record also holds action taken with the intervention, outcome (resolved, resolved with sequelae, ongoing, fatal) and treatment given.